**`Ctrl+A`, `Ctrl+W`, and `Ctrl+B` in the Claude Code session picker**

These shortcuts change which sessions appear in Claude Code's session picker, the list opened by `/resume` or `claude --resume`.

- `Ctrl+A` shows sessions from all projects on the machine, and a second press returns to the current repository.
- `Ctrl+W` shows sessions from all worktrees of the current repository, and a second press returns to the current worktree. It is only shown in multi-worktree repositories.
- `Ctrl+B` filters to sessions from the current git branch, and a second press shows all branches.